The `inference_geo` parameter of the Claude API controls inference geography on Claude 4.6 and later models. Setting `inference_geo: "us"` requests US-only inference and multiplies every token category by 1.1x: input tokens, output tokens, cache writes and cache reads. The default is global routing, `inference_geo: "global"`, which uses standard pricing. Claude Haiku 5.5 charges higher prices for prompts over 100,000 tokens, and the 1.1x multiplier applies to those higher prices too.